The team behind an archaeology field-notes assistant has two gaps after adopting the `anthropic` Python SDK 1.x: production tracing misses Claude calls, and stubbed replies in tests are ignored. One teammate suggests installing replacement tracing packages.

Both gaps share a cause. The SDK now uses `httpx2`, and tools that patch `httpx` no longer see its requests. Both also share a fix, `httpx2.alias_httpx()`, which makes `import httpx` resolve to `httpx2`. Only the location differs:

- For instrumentation, the call goes at the top of the application's entry point.
- For tests, it goes in an early pytest plugin, so that it runs before `respx`, `pytest-httpx` and the test modules load.

In either place it must come before any `httpx` or `httpcore` import, or it raises `RuntimeError`. Swapping in a `*-httpx2` instrumentation package is not the fix, and any such name must be verified as a real, populated release before the project depends on it.